A `ModelPreferences` object in MCP sampling can combine ordered hints with numeric priorities. In the example below, `claude-3-sonnet` is evaluated before the broader `claude`, and speed has the highest priority of the three factors. The preferences are advisory, and the type is deprecated as of Model Context Protocol version 2026-07-28.

```json
{
  "hints": [
    { "name": "claude-3-sonnet" },
    { "name": "claude" }
  ],
  "costPriority": 0.3,
  "speedPriority": 0.8,
  "intelligencePriority": 0.5
}
```